**Q: Once the letters go out to prospective buyers, does process-letter recommend any record keeping?**

A: One of the notes in the process-letter skill covers this. It advises keeping a log of who received each letter and when, and it explains that this log becomes the process tracker. The letters in question are those the skill drafts for a sell-side M&A process: initial process letters, instructions for indications of interest (IOIs), second round or final bid letters, and management meeting invitations. The skill is part of the Investment Banking plugin in Anthropic's GitHub repository anthropics/financial-services.